**The Microsoft 365 row never shows up**

Priya manages devices for a regional accounting firm. She pushed out managed configuration so that staff could search their Outlook mail from Claude Desktop on 3P, but on her test laptop no Microsoft 365 connector appears in settings.

Her setup uses the local Microsoft 365 connector, a server built into Claude Desktop that runs on each device and calls Microsoft Graph directly. It activates only from managed configuration, and a missing connector means that the app rejected its entry while parsing that configuration.

Priya should open `main.log` and look for a line naming the dropped entry. That file sits in the logs directory: `~/Library/Logs/Claude-3p/` on macOS, `%LOCALAPPDATA%\Claude-3p\logs\` on Windows, or `~/.config/Claude-3p/logs/` on Linux. The neighboring `mcp-server-office365-builtin.log` holds sign-in and Graph errors instead, so parsing messages won't be there.